Disabling the `bash` tool for an agent is the first of two steps that stop local changes to a `read_only` memory store in a self-hosted Claude Managed Agents sandbox (beta). The second is to give that agent no custom tools or MCP servers that write to the sandbox's filesystem. Both are needed because `read_only` access protects the store from upload only, leaving those routes able to modify the worker's local copy.